Supplying your own encryption key to protect data stored at Anthropic does not involve handing the key over. Anthropic retains no duplicate of it, and the key remains within your key management service the whole time. What Anthropic does is send that service requests to wrap or unwrap the data keys that encrypt your content. The feature that works this way is called customer-managed encryption keys, abbreviated CMEK.